**Q: We do have quality checks on our Claude API app. When would a tradeoff like lower effort or a different model still be held back?**

In two cases. Tradeoff levers are budgets, effort, model choice and multi-model architectures, and having some check isn't enough to clear them when:

1. **The eval misses the traffic class the lever touches.** A traffic class is a distinct workload, such as an interactive path or a nightly job. An eval validates only the class it covers, so levers on uncovered paths are marked "needs an eval before applying".
2. **The only check is your own manual review.** Reading outputs yourself gates free wins such as prompt caching or batch processing. It never clears a tradeoff.